The error that appears when Inference hooks deny a request can carry an extra message, called the blocked prompt message. It is the one an administrator wrote, or a default if the administrator configured nothing. The Compliance API's effective organization settings never include the message text itself, but they do report whether it is switched on, through the `deny_message_enabled` boolean in `inference_hooks_configuration`.